**Watching GitHub CI results without leaving the desktop app**

Seeing whether a pull request's continuous integration (CI) checks passed or failed does not require leaving the desktop app, provided the code is hosted on GitHub. After the pull request is opened, its status is followed through the GitHub CLI, which works behind the scenes, and can be watched inside the app. Anthropic shipped this on February 20, 2026 as PR monitoring in Claude Code on desktop.